**How do I turn a disabled Claude API telemetry destination back on, and does that clear the old delivery error?**

Call `POST /v1/organizations/telemetry_destinations/{destination_id}` with the enabled state:

```json
{ "state": { "type": "enabled" } }
```

Deliveries to the destination's OpenTelemetry (OTLP/HTTP) endpoint start again. The old error isn't cleared by this call, though, because enabling doesn't reset `delivery_health`, the part of the `TelemetryDestination` object that holds `last_error`, `last_error_at` and `last_success_at` for traces. An earlier `last_error` can still appear right after you re-enable. Spans produced while the destination was disabled aren't delivered afterward either.